**Q: I'm new to Claude Code's sandbox. How do I tell it which folders commands may touch?**

Path access lives under `sandbox.filesystem`, the setting that controls what sandboxed Bash commands can read and write. Four of its keys cover the common cases:

- `sandbox.filesystem.allowWrite` adds paths that sandboxed commands can write to.
- `sandbox.filesystem.denyWrite` blocks writing to specific paths.
- `sandbox.filesystem.denyRead` blocks reading specific paths.
- `sandbox.filesystem.ask` lists paths that need your approval before sandboxed commands use them.

Claude Code reads these keys from any settings file, so they work in `~/.claude/settings.json` (user), `.claude/settings.json` (project), `.claude/settings.local.json` (local), and your organization's managed settings.